Restaurant owners who use a wine-list assistant like seeing which importer's catalogue it is checking, but they have no wish to scroll through paragraphs of deliberation about vintages. The developer needs one line per step and nothing more.

On the Messages API, `thinking.display: "updates"` gives exactly that split. It fills in the progress updates, which are Claude's short notes between tool calls on what it found and what comes next, and it leaves the reasoning blocks empty. The assistant can show each thinking block that has text without putting reasoning on screen.

```python
# Python SDK, arguments to client.beta.messages.create
model="claude-sonnet-5-6",
thinking={"type": "adaptive", "display": "updates"},
betas=["thinking-display-updates-2026-08-18"],
```

The setting is in beta, works on supported models such as `claude-sonnet-5-6`, and needs that beta on every request. If sommeliers later ask to see the reasoning too, the fitting choice is to show a summary of the thinking instead.